**`mcp_toolset` as a Terraform object**

With the Terraform provider, `mcp_toolset` is an object inside the `tools` argument of an `anthropic_beta_agent` resource. It selects which Model Context Protocol (MCP) tools a Claude Managed Agents (beta) agent can use. This version disables one tool and keeps the others enabled:

```hcl
tools = [
  {
    mcp_toolset = {
      mcp_server_name = "github"
      configs = [
        { name = "delete_repository", enabled = false },
      ]
    }
  },
]
```

For an allowlist, add `default_config = { enabled = false }` and give the wanted tools `enabled = true`.